An empty bucket has a developer at a legal-dictation startup's marketing team puzzled. Their slogan generator runs on Claude through Google Cloud's Agent Platform, the call that named the Cloud Storage bucket went through, and traffic keeps flowing, yet no encrypted copies appear.

A likely cause is a skipped step. With Enterprise Frontier Safeguards (EFS), in beta, setting a bucket through the data controls API (also in beta, and called on the Claude API) only records the setting. EFS doesn't use the bucket until the project is opted in. The opt-in procedure is in the setup guide from the Anthropic account team, so the developer should follow it for this project. If the bucket stays empty afterwards, coverage is worth checking: EFS covers only the endpoints and models the setup guide lists, and it doesn't cover batch prediction.